# `registerAppResource` in the MCP Apps SDK

`registerAppResource`, a JavaScript server helper from `@modelcontextprotocol/ext-apps/server` (1.x), registers the HTML resource behind an MCP App, which is interactive UI that an MCP server renders inside a Claude conversation. It takes five arguments: the server, a resource name, the `ui://` URI, a metadata object with a description, and an async callback that returns the contents. The MCP Apps quickstart calls it inside `buildServer()`, before `return server;`. Here `DICE_UI` holds `'ui://quickstart/dice'` and `DICE_HTML` holds the markup.

```js
  registerAppResource(server, 'Dice view', DICE_UI, { description: 'Interactive view for roll_dice' }, async () => ({
    contents: [{
      uri: DICE_UI,
      mimeType: RESOURCE_MIME_TYPE,
      text: DICE_HTML,
      _meta: { ui: { csp: { resourceDomains: ['https://unpkg.com'] } } },
    }],
  }));
  return server;
```